Sometimes a script that Claude runs in Anthropic's sandbox needs something from a tool that the developer defined, such as an inventory lookup. Code inside the code execution container can make that call to the developer's tool. The request needs `code_execution_20260120` or the later `code_execution_20260521` as its code execution tool type, and a model other than Claude Haiku 4.5, which lacks the capability. The name of this feature is programmatic tool calling.